**Declared handles: future work named in SEP-2567**

Declared handles are an idea that SEP-2567 (created 2026-03-11) lists as possible future work for the Model Context Protocol (MCP). A handle is a server-minted identifier such as `basket_id` that carries state between tool calls. A follow-up proposal could make handle relationships explicit, and the SEP offers two example mechanisms. One is shared JSON Schema `$defs` referenced across a server's tool input and output schemas. The other is a tool annotation that marks a result field as a handle. Neither mechanism is part of SEP-2567.